A developer on a food-delivery platform routes the app's Claude API traffic through an internal gateway that her team built to chart usage. Terminal commands skip the gateway, so her debugging calls never appear on the dashboard.

The Anthropic CLI, `ant`, lets her override the API host in two ways. The `--base-url` flag goes on an individual command. The `ANTHROPIC_BASE_URL` environment variable suits a whole shell session or script:

```sh
export ANTHROPIC_BASE_URL="https://gateway.example.com"
```

The address shown is a placeholder for her gateway's own.

One interaction is worth knowing if she also uses stored login profiles. From `ant` 2.17.0, passing `--profile <name>` makes a request ignore `ANTHROPIC_BASE_URL`. Choosing the profile through the `ANTHROPIC_PROFILE` variable leaves `ANTHROPIC_BASE_URL` in force.